A report of what each Claude Enterprise group grants needs role names and permissions, yet the Admin API's group object supplies identifiers. Each identifier is resolved through the custom role endpoints. The report should tolerate a 404 on some lookups. Role catalogs are per organization while groups span the parent organization, so a role owned by another organization under that parent is not found for your key. The identifiers to resolve are listed in the group's `role_ids` field.